**Can a whole organization be stuck in view-only mode on the Claude Tag API? A teammate says that's our situation, and I figured permissions lived entirely on the key.**

Your teammate may be right, and the error code settles it. In the Claude Tag API (beta, Claude Enterprise organizations only), a `403` with `claude_tag_writes_not_enabled` is about the organization:

```text
changes through the Claude Tag API are not enabled for this organization
```

With that code, your organization can only read through this API. A key that lacks the needed scope produces a different code, `api_key_scope_missing`, so check `error.details.error_code` to tell the two apart. For `claude_tag_writes_not_enabled`, ask your Anthropic account team what your organization can change.